Handling 50 bids a week becomes possible through fast, well-reasoned refusals rather than through faster drafting, according to the go/no-go reference in the grant-rfp-writer skill of Anthropic's Small Business plugin. A response written for a solicitation that disqualifies the bidder costs an evening, often several, from someone who has few to spare, and it is rejected unscored. The reference ranks this as the costliest and most frequent mistake in the work. It therefore treats filtering as the real skill, treats writing as the easier task, and puts the bid decision first.